**Design note: tracing data in a self-hosted sandbox for Claude Managed Agents**

This note follows one tool call through Claude Managed Agents (beta) on the Claude API when the sandbox, the agent's isolated workspace, is self-hosted. A worker is the program on our machines that carries out the agent's bash and file tool calls.

Suppose the agent runs a bash command that prints the last lines of a log file. The file and the process both live on our worker and stay there. The printed lines are a tool result, and they travel to the Managed Agents service, which Anthropic operates, because that is how the model receives the outcome of a call. Self-hosting therefore keeps files local but does not hide tool output from Anthropic.

| Data | Reaches Anthropic in a cloud environment | Reaches Anthropic with a self-hosted sandbox |
| --- | --- | --- |
| Conversation history | Yes | Yes |
| Tool results | Yes | Yes |
| Skills and memory stores | Yes | Yes |
| Sandbox files | Yes, along with sandbox state | No, files and processes stay on the worker |

Two built-in tools bypass our network altogether. Web search and web fetch execute on Anthropic's side rather than in the sandbox, whichever environment we use.

Retention follows the service and not the sandbox. The choice of environment alters neither the compliance coverage of Managed Agents nor how long conversation history is kept. Sessions are stateful resources whose transcripts persist until we delete them. Managed Agents is not eligible for ZDR; the single exception is self-hosted Managed Agents under Legacy ZDR, an arrangement in which the customer runs the whole service rather than only the sandboxes.